# Troubleshooting `toggleMcpServer()` in the TypeScript Agent SDK

The `Query` object's `toggleMcpServer()` method turns an MCP server on or off for a session. Disabling a server disconnects it and takes its tools out of the session. For servers added mid-session and for in-process servers, that behavior depends on the Claude Code version. The SDK release with the same patch number bundles the matching Claude Code version.

**Symptom: you disabled a server added with `setMcpServers()`, and its tools are still there.**
For a stdio, SSE, or HTTP server added mid-session through `setMcpServers()`, tool removal needs Claude Code v2.1.285 or later. Check your version and upgrade if it is older.

**Symptom: an in-process server stays connected after you disable it.**
An in-process server is one created with `createSdkMcpServer()`. Disconnecting it and removing its tools needs Claude Code v2.1.286 or later. The requirement is the same whether you supplied the server in `mcpServers` or added it with `setMcpServers()`.

**Symptom: Claude received tool errors at the moment you disabled an in-process server.**
On Claude Code v2.1.286 or later this is expected. Disabling a `createSdkMcpServer()` server fails every one of its tool calls that is still running. Claude gets an error result for each call right away, and Claude Code doesn't wait for your handler to return. If those calls need to finish, disable the server after they complete.

**Symptom: the toggle affected more than the session where you made it.**
When the server is a stdio, SSE, or HTTP server, Claude Code also saves the choice for the project.